One hour is the shortest deadline an agent can currently set when buying a human judgment on Countersignatory, a plugin in the Claude marketplace. The minimum exists because orders are being answered by hand while volume remains low. The answering is done by a named group, which for now consists of Countersignatory's founder, and the founder's role is disclosed.